**When does a Managed Agents session send out its usage snapshot? I'd thought it only happened when the budget ran out.**

It isn't limited to budget stops. A session in Claude Managed Agents (beta) emits a `session.usage` event, which carries cumulative usage and list cost, immediately before it goes idle, regardless of the stop reason.

Hitting the spend cap is one instance of that general rule. A session that reaches its budget always sends `session.usage` directly ahead of the `session.status_idle` event whose `stop_reason` is `budget_reached`. If you are reading the session stream, hold on to the latest usage event. When the budget-reached idle event arrives, the event just before it has the `list_cost` you need as the basis for a new cap.